Anthropic rules out four uses of the personal data found in Claude's training data. It does not use that data to contact people, to build profiles about them, or to try to sell or market anything to them, and it does not sell the information itself to any third party. The same four exclusions cover the chats and coding sessions that users of consumer products such as Claude Free, Pro and Max allow Anthropic to use, which serve solely to make Claude better for everyone.